**The `multiagent` block and beta headers (Claude Managed Agents)**

The `multiagent` block on an agent sets up delegation from a coordinator to subagents, and it needs no beta header of its own. The SDK already sets `managed-agents-2026-04-01` on all `client.beta.agents.*` and `client.beta.sessions.*` calls. This Python SDK call therefore passes no header:

```python
agent = client.beta.agents.create(
    name="Research assistant",
    model="claude-opus-5-6",
    system="Delegate independent sub-questions to copies of yourself. When a request needs dozens of sources read, start a workflow run.",
    multiagent={"type": "multiagent_20261001",
                "subagents": {"type": "enabled", "predefined_agents": [{"type": "self"}]},
                "workflows": {"type": "enabled"}},
)
```